The version number tells a Claude API developer which Fable announcement to read. For capabilities, API changes and availability of Claude Fable 5.2 or Claude Mythos 5.2, the address is `https://platform.claude.com/docs/en/models/fable-5-2/whats-new-fable-5-2.md`, What's New in Claude Fable 5.2. When the model is Claude Fable 5 or Claude Mythos 5, the capabilities, API changes and availability stages are at `https://platform.claude.com/docs/en/about-claude/models/introducing-claude-fable-5.md`, a separate page titled Introducing Claude Fable 5.